**Q: If agents run the whole quant research loop, I take it they also decide which signals go forward?**

They don't. In the loop described in Anthropic's guide "The AI Investment Firm", the human researchers review the scored signals and decide which to pursue. The agents do the steps before that, and the work is divided among three roles. A planner agent proposes hypotheses. Researcher agents write and test signal code, working in isolated copies of the codebase. An evaluator agent scores each signal against the firm's criteria. The guide lists this arrangement, running the research loop with agents, as one of four main use cases for Claude in front-office quantitative research.